The Hubstaff MCP server is the subject of Hubstaff's listing in the Claude marketplace. According to that listing, the server "enables AI tools to understand and work with workforce data in real time." The claim has two parts: AI tools can understand the workforce data and can also work with it, and the listing says this happens in real time.